From 26 active Claude users to 503, or more than half of the company: that growth followed a company-wide rollout in January of the year Anthropic published its customer story on the firm. The decision to roll out came from a trial late in the previous year, when ten employees were given Claude and shifted nearly all of their daily work onto it in a matter of weeks. The figures come from the story about TAMKO Building Products, the shingle maker led by David Humphreys.